On Tuesday, a graduate student named Mei spent an hour describing her zebrafish regeneration experiments to Claude. On Friday she opened a fresh conversation and asked, "What should I try next?" The reply showed no knowledge of fish, fins or anything else she had said.

The explanation is memory. Unless memory is on, a new Claude chat starts with nothing from the user's earlier chats. Claude replies from its context, meaning the current message, the rest of that chat and any attached files, and Tuesday's discussion lived in a different chat.

With memory off, Mei needs to put the background into the new chat by describing her project in her message or attaching a file. The Claude Academy course AI Fluency for Scientists (beta) also covers how to make context persist between sessions.